Resuming an agent deployment on the Claude API platform is logged in the compliance activity feed under the word "unpaused", so the type name does not contain "resumed". Someone reading `GET /v1/compliance/activities` to trace when a deployment was paused and when it was resumed needs two types. A pause appears as `platform_agent_deployment_paused`. A resume appears as `platform_agent_deployment_unpaused`, in an object called `PlatformAgentDeploymentUnpaused`.